**Q: I'm reviewing a PR in anthropic-sdk-ruby that uses an API response without checking it first. Should I suggest a check, just for robustness?**

Generally no. REVIEW.md, the repository's code review instructions for the Anthropic SDK for Ruby, tells reviewers not to report a missing runtime check of an API response, a missing runtime type check of input the caller's types cover, or missing client-side validation. It also says not to suggest one as an idiom or for robustness.

Two exceptions apply. One is a value that decides a security or permission question. The other is reading into an error body that may not be an object, where that read would otherwise throw, though the fields it reads still pass through as-is.